**Update RBAC Group (Claude Platform Organization API)**

Update RBAC Group is the Claude Platform Organization API endpoint that updates the name of an RBAC Group, a group of users in the Claude Enterprise tenant. The group is identified by its ID in the path:

```
POST /v1/organizations/rbac_groups/{rbac_group_id}
```

One kind of group is excluded. Groups provisioned by an identity provider, which have source type `"scim"`, cannot be modified via the API.